**`k12-check-for-understanding`: descriptions leave the work undone**

The `k12-check-for-understanding` skill in Anthropic's anthropics/k12-teacher-skills repository requires the text description of a figure to leave the item's work undone. Claude first names the one thing the item asks the student to do, then writes text that still makes the student do it. For a line split into fourths that asks which point is at 3/4, "points A, B, C and D, one on each mark after 0" keeps the counting with the student, whereas "Point C is 3 jumps from 0" has already done it.